Donations fund a food-bank scheduling tool, and its volunteer developer finds the coding agent on Claude Opus 5.5 too pricey for routine chores. He asks how much quality a cheaper model would give up.

Model choice is one of the cost-for-intelligence tradeoffs on Claude Platform, and Claude Sonnet 5.5 sits below Claude Opus 5.5 in cost and capability. Anthropic ran Claude Sonnet 5.5 alone on its internal agentic-coding benchmark of 370 repository tasks on September 24, 2026, one attempt per task. At its default effort, `high`, it scored 77.8% for $0.33 USD per attempt.

That is about 9 points below Claude Opus 5.5 at its own default, `medium`, for about two fifths of the cost. Anthropic advises judging such a switch on cost per completed task rather than per token.